Three different sets of permissions lead to the same switch. A user with `roles/claude.admin` in a Claude Models on Google Cloud (Anthropic managed) organization enters the Claude Console from the Google Cloud console. A Claude Platform on AWS user holds the Admin role, with an IAM principal allowed `UpdateComplianceSettings` on `Resource: "*"`. An organization admin acts for a standalone Claude Console organization, where the result is immediate. Each of them turns on the **Compliance API** toggle on the Compliance page (`platform.claude.com/data-controls/compliance`).